The next-step question in Claude for Manufacturing's supplier-quote-request skill reads: "Pursue <supplier>, look into the alternatives, or ask the suppliers to clarify?" The skill has Claude end its bid comparison reply with this question, which hands the recommendation back to the buyer. A buyer who picks one of the three options is stating a preference about what to do next. The answer is never treated as a selection or an award.